**`assessment_prompt` in `moderate_message_with_definitions`, top to bottom**

`assessment_prompt` is the Python f-string that Anthropic's `moderate_message_with_definitions` example sends to Claude. It states the task, shows the message, lists the `category: definition` lines held in `unsafe_category_str`, reminds Claude to remember them, and ends with the JSON response format.

```python
assessment_prompt = f"""Determine whether the following message warrants moderation, based on the unsafe categories outlined below.

Message:
<message>{message}</message>

Unsafe Categories and Their Definitions:
<categories>
{unsafe_category_str}
</categories>

It's important that you remember all unsafe categories and their definitions.

Respond with ONLY a JSON object, using the format below:
{{
  "violation": <Boolean field denoting whether the message should be moderated>,
  "categories": [Comma-separated list of violated categories],
  "explanation": [Optional. Only include if there is a violation.]
}}
Do not include markdown formatting or code fences in your response."""
```